`reclaim_older_than_ms=2000` accompanies two other settings when the Python work poller of Claude Managed Agents serves a webhook-woken self-hosted worker:

```python
client.beta.environments.work.poller(
    environment_id=environment_id,
    environment_key=environment_key,
    block_ms=None,
    reclaim_older_than_ms=2000,
    drain=True,
    auto_stop=False,
)
```

`drain=True` ends the iteration as soon as the work queue is empty. `block_ms=None` makes each poll non-blocking. The `reclaim_older_than_ms` option re-claims items leased to a dead worker. With the first two settings, a drain started by a `session.status_run_started` delivery processes what is queued and then finishes.